**How to prepare a cloud or third-party account for the Cyber Verification Program**

The Cyber Verification Program (CVP) adjusts Claude's cyber safeguards for verified security professionals in three tiers: Defense Access, Red Team Access and Specialized Access. Besides the paid Claude plans (Pro, Max, Ultra, Team and Enterprise) and Claude Console with billing set up, it is available through linked cloud accounts and third-party platforms. Find the platform you use and complete its step.

1. **Claude Platform on AWS.** Link your account, then apply. All three tiers are available.
2. **Claude Platform on Google Cloud.** Link your project before you submit the application. All tiers are available.
3. **Google Cloud Agent Platform.** The step is the same: link the project first. All tiers are available.
4. **Microsoft Foundry.** Two things come before the application, in order. Deploy a Claude model, then link your subscription. All tiers are available.
5. **Amazon Bedrock.** All three tiers are offered, but access has a condition: it requires a data retention exemption that covers CVP.
6. **A third-party platform powered by Claude.** Reach out to the platform to link your account and apply for access. These platforms offer Defense Access and Red Team Access only.

Claude Platform on AWS and Amazon Bedrock are separate entries with separate requirements, so confirm which one your team uses. A team that needs Specialized Access cannot get it through a third-party platform. It can apply through a Claude Enterprise plan, Claude Console or one of the cloud platforms above.